**How to start using CMEK on the Claude Platform**

Customer-managed encryption keys (CMEK) let an organization on the Claude Platform encrypt certain data at rest with a key of its own. Setting it up involves Anthropic, the organization's cloud key management service (KMS), and an admin of the organization.

**Before starting.** The key is one that the organization owns in its KMS. Anthropic supports two options for this, AWS KMS and Google Cloud KMS.

**Step 1: Request access.** Contact your Anthropic account team and ask for access to CMEK. This request comes first, before any key is attached.

**Step 2: Attach keys to workspaces.** Once access is in place, an admin attaches a key to each workspace. There are two ways to do it:

- in the Claude Console, or
- with the Admin API.

**Step 3: Check which workspaces have a key.** Attachment happens workspace by workspace. A workspace that has no key attached isn't affected by CMEK, so review the list of workspaces and confirm that a key is attached to every one you intended to include.

**After setup.** Rotation of the key is something you do in your own KMS, and so is revocation. Your KMS can log key operations. To learn what revoking a key covers, read Anthropic's CMEK docs, which explain it.